# Upgrade checklist: moving to Claude Code 2.1.239

Work through these checks after updating from a version older than 2.1.238. Running `claude --version` shows the installed version.

- **Prompt editing.** Decide on a value for `keybindingFlavor`, a setting added in 2.1.238 (August 20, 2026). Leaving it at the default, `"classic"`, changes nothing. Choosing `"readline"` gives Ctrl+W its Bash meaning of deleting back to the previous whitespace. Version 2.1.239 (August 21, 2026) widened `"readline"` to word keys: punctuation separates words, Alt+F and Ctrl/Option+→ stop at the end of a word, Alt+D deletes up to that point, and Ctrl+Y pastes the deleted text back.

- **Messages between sessions.** Cross-session messaging is the feature through which one Claude Code session writes to another. Version 2.1.238 ended two silent outcomes. A send to a session on the same machine that refuses inbound messages, such as one set to `crossSessionInbound: "refuse"`, began reporting "refused" where it had appeared to succeed. A session whose inbox dropped messages, through a rate limit or a full queue, began notifying the sender.

- **Python projects that call Claude.** If a project depends on the `anthropic` package at 0.x, `/claude-api upgrade`, added in 2.1.239, migrates it to 1.x. The `claude-api` skill's Python reference was revised for 1.x in that release, including the use of `anthropic.Timeout` for timeouts in place of `httpx.Timeout`.